The 3-statement-model skill, part of Anthropic's anthropics/financial-services repository, directs Claude to use Python with openpyxl when the output is a standalone .xlsx file. Cells get formula strings:

```python
ws["D15"] = "=D14*(1+Assumptions!$B$5)"
```

Claude then runs `recalc.py` before delivery. The skill's modeling principles apply identically here and in its other environment, Office JS running inside Excel.